`blockReadsOutsideWorkingDirectories` is a Claude Desktop key that limits reads outside a Code session's working directories. Those directories consist of the session's own folder together with any allowed roots, the folders listed in `allowedWorkspaceFolders`. The key protects against content that a session reads and that steers Claude toward the user's files. It offers no protection against the user.